**Sharing a starter repo without a credential in it**

Organizers of a weekend robotics hackathon are handing out a Python starter project that uses Claude Managed Agents. Every participant has their own credentials, so the template cannot contain a key.

The `anthropic` SDK handles this by resolving credentials from the environment. Participants install it and build the client with no arguments:

```bash
pip install anthropic
```

```python
import anthropic

client = anthropic.Anthropic()
```

The client picks up `ANTHROPIC_API_KEY`, `ANTHROPIC_AUTH_TOKEN`, or a profile created by `ant auth login`. This is the preferred form for local development, since nothing is hardcoded and the same file works on each laptop.

An explicit form also exists, `anthropic.Anthropic(api_key="your-api-key")`. It is reserved for code that must inject one specific key, which the starter project does not need to do.